The Support contacts setting on the Claude Enterprise plan, which decides who can reach Anthropic's human support team, has two defaults at launch: the feature is turned on, and Always include Admins and Owners is checked. These defaults preserve existing behavior. Admins and Owners keep human support access with no configuration work, while other users get AI support unless they are added to a designated group.